**Q: We script Claude Code with `claude -p` in auto mode. When auto mode couldn't check an action, I want the finished run's `is_error` to stay false. Will that also guarantee exit code 0?**

You can control the field, but the exit code isn't guaranteed. Setting `CLAUDE_CODE_DISABLE_UNCHECKED_ACTIONS_ERROR` to `1` keeps a `success` result's `is_error` field false when a `claude -p` or Agent SDK run finishes after auto mode couldn't check an action. With text or JSON output, `claude -p` can still exit with code 1 if auto mode's safety check doesn't run for the session.

```bash
export CLAUDE_CODE_DISABLE_UNCHECKED_ACTIONS_ERROR=1
```

Claude Code reads this variable from the launch environment only, and it requires v2.1.337 or later.